**How a self-hosted Claude Managed Agents server handles large MCP results**

Model Context Protocol (MCP) servers give agents tools that act in other systems, such as an issue tracker. A self-hosted Claude Managed Agents server connects to them from inside your network, and the size of each tool response determines what happens to it. Self-hosted Claude Managed Agents is available by request through an Anthropic account team.

The first size rule is a hard ceiling. Any MCP response over 8 MiB is refused. The agent's model never receives that tool result, and an error reaches it in the result's place.

The second rule covers responses that fit under the ceiling but are still long. The server stores up to 8 MiB of a result, yet long results are shortened, so the model might read only part of what was stored. Storage and reading are therefore two separate quantities, and knowing that the server kept a result does not tell you that the model saw all of it.

Two hypothetical calls to an internal issue tracker show the difference:

| Response size | What the server does | What the model reads |
|---|---|---|
| 12 MiB | Refuses the response | An error |
| 5 MiB | Can store it, since it is within 8 MiB | Possibly only part of the result |

In the first row the failure is explicit, because an error replaces the output. In the second row the response is accepted, and the thing to watch for is an agent working from a portion of the data.